A research software engineer gets the same request from lab members again and again: merge these single-cell studies and send back something ready to plot. He wants one call that does the whole job. The scvi-tools skill in Anthropic's bio-research plugin provides it in its scRNA-seq integration reference: `integrate_datasets(adatas, batch_key="batch", labels_key=None, n_top_genes=2000, n_latent=30)`. The `adatas` argument is a dictionary of {batch_name: AnnData}, `n_top_genes` is the number of highly variable genes, and `n_latent` is the number of latent dimensions. It returns the integrated AnnData together with the trained model.

```python
adatas = {
    "study1": sc.read_h5ad("study1.h5ad"),
    "study2": sc.read_h5ad("study2.h5ad"),
    "study3": sc.read_h5ad("study3.h5ad")
}

adata_integrated, model = integrate_datasets(
    adatas,
    labels_key="cell_type"
)
```

Here `sc` is scanpy. The optional `labels_key` names the column of cell type labels.